**Secrets and ConfigMap in the `claude-agent` namespace**

The `claude-agent` namespace in a deployment of the Claude Agent SDK Kubernetes hosting cookbook holds three secrets and one ConfigMap. `anthropic-api-key` carries `ANTHROPIC_API_KEY`, `gateway-tenants` carries `GATEWAY_TENANTS` as token:tenant pairs with tokens from `openssl rand -hex 16`, and `egress-proxy-tls` carries `ca.crt`, `proxy.crt` and `proxy.key`. The `agent-config` ConfigMap sets `AGENT_IMAGE` and `STANDBY_POOL_SIZE`, which is 2 in the example, with `$REG` standing for the image registry:

```bash
kubectl -n claude-agent create configmap agent-config \
    --from-literal=AGENT_IMAGE=$REG/agent:latest \
    --from-literal=STANDBY_POOL_SIZE=2
```